An on-call engineer at a video streaming company is paged in the evening because responses have become slow. One quick query will not explain it. Finding the cause will take a chain of lookups in Honeycomb, and he would like help that carries the chain forward without him directing each step.

The Honeycomb plugin in the Claude plugin marketplace includes an agent for this, `honeycomb-investigator`. Its description says to use it when the user needs an autonomous, multi-step investigation of a production issue using Honeycomb. The example context in its listing is close to his evening: a user received a PagerDuty alert about high latency.

He should pick it over the plugin's other agent, `instrumentation-advisor`, whose purpose is improving an application's observability by analyzing its codebase against what Honeycomb receives.